**`IAuthService`**

`IAuthService` is the authentication interface of the Zoom Meeting SDK for Windows. The partner-built Zoom plugin in Anthropic's knowledge-work-plugins repository lists five of its methods. Three return an `SDKError`: `SetEvent(IAuthServiceEvent*)` sets the auth callback, `SDKAuth(AuthContext&)` authenticates with a JWT, and `LogOut()` logs out. The remaining two return information. `GetAuthResult()` gives the auth status as an `AuthResult`, and `GetAccountInfo()` gives account info as an `IAccountInfo*`.